`NODE_EXTRA_CA_CERTS` is the environment variable that makes Claude Code trust a custom Certificate Authority (CA) directly. Its value is the path to the CA certificate file:

```bash
export NODE_EXTRA_CA_CERTS=/path/to/ca-cert.pem
```

Export it before you launch Claude Code, since variables from your shell are read once at startup and a running session doesn't pick up later changes to the shell environment.